### `totalFiles`, `totalLines` and `timedOut` in `Grep` output (Python Agent SDK)

`totalFiles` and `totalLines` are optional totals from `Grep`, the Python Agent SDK's regular-expression search tool, taken before the `head_limit` and `offset` inputs trim the result. `totalFiles` applies to `files_with_matches` mode and requires Claude Code v2.1.208 or later. `totalLines` applies to content mode and requires v2.1.210 or later. `timedOut`, which requires v2.1.317 or later, is True when the search stopped early, so the results may be incomplete.

```python
# Excerpt of the Grep output
{
    "totalFiles": int | None,
    "totalLines": int | None,
    "timedOut": bool | None,
}
```